**I thought Managed Agents budgets were only checked before model requests. Does that still hold with async tools?**

Not entirely. When a Claude Managed Agents (beta) session uses async tools, the platform checks the budget before each tool call as well as before each model request. After the session reaches its cap, new tool calls don't run.

Work that is already open is a different matter. It can keep adding to list cost, the session's total at public list rates, until it ends. That includes a call you allow while the session is at the cap, so approving one can still raise the total.